**Which tool names does the Supersei CRM connector expose for leads and tasks?**

The Supersei CRM listing in the Claude marketplace names the tools, meaning the individual actions that Claude can call. Those dealing with leads include `create_lead`, `assign_lead`, `change_lead_stage`, `add_lead_flags` and `add_note`. Two have bulk in their names: `bulk_delete_leads` and `bulk_enroll_in_sequence`. Tasks and meetings are handled by `complete_task`, `cancel_task` and `cancel_meeting`. For campaigns, the list shows `create_email_campaign` and `cancel_campaign`. It also has `create_custom_field` and `create_company`. The listing notes that bulk actions are prepared as drafts and need a confirmed count.